# Worked example: preparing Windows laptops for Claude Desktop (3P)

A team runs Claude Desktop on a third-party (3P) deployment on Windows laptops. Another app that the team relies on uses `Ctrl+Alt+Space`, users are running short of room for Claude's working files, and the office network blocks `api.anthropic.com`. The administrator writes:

```json
{
  "quickEntryDefaultShortcut": "Ctrl+Alt+K",
  "workspaceVmDiskSizeGB": 40,
  "skipWebFetchPreflight": true
}
```

**The shortcut.** Outside macOS, where it is double-tap Option, Quick Entry's built-in shortcut is `Ctrl+Alt+Space`. `quickEntryDefaultShortcut` (since version 3.1623.0) replaces it, but only for people who haven't set their own in Settings. A user who already picked a shortcut keeps it.

**The disk.** Raising `workspaceVmDiskSizeGB` from the unset size of 10 GB leaves existing files in place. Each disk grows the next time the workspace virtual machine starts with at least 5 GB free on the laptop. A machine with 3 GB free therefore doesn't grow yet, and because it is under 5 GB, the app may clear idle tasks' caches and old temporary files. The administrator reserves the full 40 GB on devices and in backups, since deleting files may not free device space. On Windows with under 20 GB free, restarting Claude a few times can. To halt further growth later, the value goes to `10`. Removing the key would also turn off space reclaiming.

**Web fetching.** By default, Claude Code's WebFetch tool checks each domain against Anthropic's content blocklist at `api.anthropic.com`, which sends Anthropic the hostname where that host is reachable. On this network the check can't complete, so every WebFetch in Code sessions would fail. With `skipWebFetchPreflight` (since 1.37937.0) on, Code sessions fetch without the lookup. Had the team listed `WebFetch` in `disabledBuiltinTools`, its list of blocked tools, no lookup would be made whatever this key said.